**Design note: token sizing for a transcript-to-report pipeline on the Claude API**

*Workload.* The pipeline reads meeting transcripts and writes one report per project. Typical projects send about 60K tokens and receive a few thousand. The largest send around 450K tokens and need reports of up to 100K tokens.

*Limits that matter.* A model's context window is how many tokens it can take in, and its max output is the most it can generate in one response.

*Input side.* A 450K-token prompt is far past the 200K context window of Claude Haiku 4.5 (`claude-haiku-4-5`), which cannot hold any prompt longer than 200K tokens. Each of the other 17 current Claude models offers a 1M window, five times that size. Three of those 17 are the Claude Mythos models, which only verified organizations can use.

*Output side.* A 100K-token report exceeds 64K, the max output of `claude-haiku-4-5`. Any other current model can produce between 64K and 128K tokens, again with Mythos restricted to verified organizations.

*If we want a Haiku model.* The family has two current, Active members. Claude Haiku 5.5 (`claude-haiku-5-5`) has 1M context and 128K max output, so it fits every project. Claude Haiku 4.5 fits only the typical ones. It is also the one Haiku with a dated full ID, `claude-haiku-4-5-20251001`.

*If we want an Opus model.* Sizing does not depend on the version. `claude-opus-4-6`, `claude-opus-4-7`, `claude-opus-4-8`, `claude-opus-5`, `claude-opus-5-5` and `claude-opus-5-6` all have a 1M context window and a 128K max output.

*Decision.* Large projects never route to `claude-haiku-4-5`. The router keeps a single pair of limits for all six current Opus versions, and swapping one for another needs no change to the sizing code.